The Model Context Protocol (MCP) establishes communication using JSON-RPC 2.0 messages among three kinds of participant. Hosts are the LLM applications that initiate connections. Clients are connectors that live within the host application. Servers are the services that provide context and capabilities. The client is therefore part of the host application, while the server is the party supplying context and capabilities.